Suppose a TypeScript app has created a profile and now wants its Claude API messages to carry that profile. The link is the profile's returned id, which goes into `user_profile_id` when calling `client.messages.create`. Creating, fetching and listing the profiles themselves happens elsewhere in the SDK, on `client.userProfiles`, through `.create(...)`, `.retrieve(id)` and `.list()`. That namespace is non-beta.

```typescript
const one = await client.userProfiles.retrieve(id);
const all = await client.userProfiles.list();
```